# Reference: sports data in the Claude apps

When asked about sports, Claude can look up current scores, standings and game statistics. The answer always comes as text. Sports data has no visual widget on any platform.

## Leagues and sports covered

| Category | Coverage |
|---|---|
| US professional leagues | NFL, NBA, NHL, MLB, WNBA, MLS |
| US college sports | NCAA football, NCAA men's basketball, NCAA women's basketball |
| International soccer | English Premier League, La Liga, Serie A, Bundesliga, Ligue 1, Champions League |
| Individual sports | Tennis, golf, NASCAR, cricket, MMA |

## Kinds of data

What Claude returns depends on the question. The possibilities are:

- recent results and live scores
- upcoming games
- league standings and rankings
- detailed game stats, which include box scores and player stats

## Exception

Golf and NASCAR are both covered, but detailed game stats are not available for either one.

## Sample questions

A fan who asks "Who do the Bundesliga leaders play next?" is requesting standings and an upcoming game, both of which Claude can look up. Someone who wants the box score from last night's WNBA game is asking for detailed game stats in a supported US professional league. A college fan can ask for NCAA women's basketball rankings. A request for detailed stats from a NASCAR race falls under the exception and cannot be filled. In each case where data is returned, the reply is written out as text, whether the person uses Claude on web, desktop, iOS or Android.